A tester for a fitness-coaching product reports that only a couple of letters appear where the brand mark should be when gyms agree to pay for their own AI usage. The designer offers a wide banner image as a fix.

The letters are the app's initials, which customers see when an OAuth app for Linked billing has no logo. Linked billing is the beta Claude API feature in which customers pay through their own Claude organization.

A wide banner won't qualify. The logo has to be a square PNG or JPEG file, 256 to 2,048 pixels a side, no larger than 2 MB. A 512 by 512 PNG under that size works, and the upload saves at once. The homepage works differently: an Admin enters it on the app's **Appearance** tab in the Claude Console and clicks **Save changes**.